**Why channels work for one Claude Code login and not another**

A developer signed in to Claude Code with an Anthropic Console API key may find that channels work with no admin action, while someone on a claude.ai Team or Enterprise plan finds them blocked. Channels, in research preview, push messages from an MCP server into a running session, and their default follows the authentication method. Team and Enterprise need an Owner to turn them on. Console allows them unless the organization deploys managed settings, which blocks them until an admin sets the master switch, `channelsEnabled`.